Imagine a Claude Managed Agents session with `web_search` disabled, in which the agent names that tool anyway. The server refuses without evaluating any permission policy, and the tool-use event shows `evaluated_permission: "deny"` with nothing that describes a policy. Events recorded before the policy field was introduced have the same gap. These are the two situations in which the `evaluation` object is missing, so a client should check that it exists before reading `evaluation.type`.